**Measuring what difference a plugin makes**

A plugin that loads in Claude Code and passes validation has files that parse, but that doesn't tell you how its results compare with having no plugin at all. To find out, write eval cases and set the plugin's results beside a run in which the plugin is absent. The command that supports this with-and-without comparison is:

```bash
claude plugin eval
```